No active claude.ai login, connectors turned off, `CLAUDE_CODE_SAFE_MODE` being set, or a network that doesn't allow claude.ai: these are the four conditions to rule out when Claude Code is unable to read your connectors, the remote MCP servers on your claude.ai account. `claude mcp add --web` reports that problem as `Claude Code couldn't read your claude.ai connectors` and stops. When the trouble is reaching the site at all, retry, and inspect your network connection after repeated failures; that case prints `Claude Code couldn't reach claude.ai`.